An infrastructure lead built a slim container with Claude Code v2.1.224 and Git to execute sessions on his organization's servers. Now the same machines are supposed to handle Claude Tag sessions too, and the image has no Python in it.

The image needs two changes. In a Claude Code self-hosted environment (public beta on Team and Enterprise plans), the process that executes sessions is called a runner. Version 2.1.224 is the general minimum for a runner, but one that serves Claude Tag sessions needs Claude Code v2.1.229 or later.

It also needs `python3` on its `PATH`, because the control plane supplies hooks for Claude Tag sessions and those hooks run `python3`. He should rebuild the image with v2.1.229 or later and make sure the runner can find `python3`.